A managed services engineer looks after several client organizations that sit as sub accounts under one Zoom account. He wants one app to set up, review and retire the Cisco and Polycom rooms in those sub accounts.

For that job, the Zoom plugin for Claude lists the classic OAuth scope `crc_rooms:master` in its oauth skill's classic scopes reference. A scope is a named permission that an app requests from Zoom. This one views and manages a sub account's managed Cisco and Polycom rooms information.

Its ten associated APIs cover two kinds of object. For managed rooms there are Create, Get, List, Update and Delete calls, and room templates have the same five operations. The engineer requests `crc_rooms:master` because it spans both reading and writing at the sub account level.